**Sales wants to promise zero data retention in a proposal this week, and we'd verify eligibility after the customer signs on. Is that order fine?**

Reverse it. Anthropic's eligibility check for your customers ("end customers") has to be finished before you offer one of them zero data retention (ZDR) on a model the check covers. The check applies to certain Claude models only, so first confirm whether the model in your proposal is among them. If it is, and the company turns out not to be eligible, you must serve it with standard data retention on that model. One exception changes the timing: if Anthropic has given you a later date for a specific model, the steps for that model are due by that date.